What a webhook hostname resolves to matters each time Anthropic connects, not only when the endpoint is registered for Claude Managed Agents. Should a DNS change point the name at an IP address that is not public, the endpoint is disabled at once, without waiting for failures to accumulate. Re-enabling happens in the Console, and missed events stay missed. This case is labeled `auto-disabled: endpoint URL resolved to an invalid address` in `disabled_reason`.